# Pre-rollout checklist: reviewing Claude Desktop 3P settings in the Enterprise Admin Console

Administrators who know MDM or bootstrap delivery will find the same configuration keys in the Enterprise Admin Console, except where the console's limitations apply. They are spread over **Connection**, **Capabilities**, **Connectors**, **Telemetry & updates**, **Limits**, **Appearance**, and **Plugins**, all under **Organization settings > Desktop 3P**. After saving a connection, work through these checks.

- [ ] **Telemetry.** Telemetry to Anthropic starts switched on. Review it on **Telemetry & updates**, along with usage analytics, OpenTelemetry export, and audit log export.
- [ ] **Updates.** Set the update policy, the relaunch window, and the re-check interval on that same page.
- [ ] **Marketplaces.** Add any Anthropic or Salesforce plugin marketplace that you want, because Claude Desktop doesn't add them on its own. On **Plugins**, the **Add** menu lists choices under **Curated by Anthropic** and **From partners**.
- [ ] **MCP servers and extensions.** Use **Connectors** for managed MCP servers, built-in connectors, users' own MCP servers, and desktop extensions.
- [ ] **Usage and sessions.** Use **Limits** for the per-user token limit, its window, and automatic deletion of idle sessions.
- [ ] **What users see.** Use **Appearance** for the banner, end-user attribution, feature announcements, and deprecation warnings.
- [ ] **Emptied lists.** Check **Allowed workspace folders** and **Allowed plugin MCP servers**. A saved list whose last entry was removed is still set, and an empty set list permits nothing. If you meant to drop the limit, choose **Not set** in the list's row.